**Open to any address, or closed to all of them**

One keyword separates a browser agent whose URLs go unchecked from one that can't navigate to a URL at all. With Anthropic's beta browser toolset in TypeScript, `undefined` is the same as passing nothing: the SDK runs no check, and the API applies no filter of its own. Writing `null` blocks each `navigate` that names a URL. The setting is `urlPolicy`, and its Python counterpart is `url_policy`, where `None` does the blocking. `MyBrowser` stands for your driver class, and `backend` for the browser it controls.

```typescript
new MyBrowser(backend, { urlPolicy: undefined }); // unset: URLs unchecked
new MyBrowser(backend, { urlPolicy: null });      // URL navigation refused
```